**Per-thread cost fields in Java, PHP, C# and Go**

*Our Managed Agents services are a mix of Java and Go. Can we see cost and running time for one thread in a session, and what are the fields called in each SDK?*

Yes. In Claude Managed Agents (beta), every session thread carries its own `usage` object containing `list_cost` (cost at public list rates) and `active_seconds` (active time). The spelling varies by SDK language:

| Field | Java, PHP | C#, Go |
| --- | --- | --- |
| `usage` | `usage` | `Usage` |
| `list_cost` | `listCost` | `ListCost` |
| `active_seconds` | `activeSeconds` | `ActiveSeconds` |

One caution: thread figures are rounded independently and leave out the session's running-time cost, so use the session's own `list_cost` as the authoritative total.